After a cleanup of old resources, a pottery studio's class-reminder agent no longer starts on Sundays. The developer suspects the cleanup but needs to know which piece is gone.

Claude Managed Agents (beta) records the answer. Each trigger attempt of a scheduled deployment creates a deployment run, and a failed run includes an `error` whose `type` describes why session creation was rejected. Example values are `environment_archived_error`, `agent_archived_error` and `session_rate_limited_error`. A run that failed on an archived environment contains fields like these:

```json
{
  "session_id": null,
  "error": {
    "type": "environment_archived_error",
    "message": "environment `env_01abc` is archived"
  }
}
```

Here `session_id` is `null` because no session was created, and `error.message` names the environment at fault. Reading `error.type` lets the studio's developer tell an archived environment or agent apart from a rate limit on session creation.